**Q: I administer our Claude Enterprise plan and keep hearing about "dynamic workflows" in Claude Code. What are they, and do I have to switch them on?**

Dynamic workflows let Claude carry a large engineering task from start to finish within a single Claude Code session. Migrations, audits and codebase-wide bug hunts are typical examples. The feature is available for Claude Enterprise plans.

You don't have to enable anything. June 8, 2026 is the date on which dynamic workflows become available, and they turn on by default for your whole Enterprise organization at that point. The default matters because one run can last for hours and use more tokens than a typical Claude Code session. For that reason, admins should decide who has access before June 8, 2026.